**Claude in Chrome capability (Claude Enterprise custom roles)**

Claude in Chrome is the browser extension that lets Claude browse and act on web pages on the user's behalf. On the Claude Enterprise plan, custom roles include a capability of the same name that grants access to the extension. It applies to members whose role is set to "Custom," and it can grant access only if the feature isn't disabled at the organization level.